A brewery owner is taking a cash forecast to a lender and expects to be asked where the numbers came from. The cash-flow-snapshot skill in Anthropic's small-business plugin tells Claude always to say what a forecast was built from, since a line like "based on QuickBooks and Shopify payouts through Jul 27" is what makes it defensible. Anything unavailable is listed too:

```
Built from: QuickBooks (AR, AP, fixed costs), Shopify (payout timing), Ramp
(uncoded card spend).
Not available this run: Stripe — auth expired. Any Stripe revenue is missing
from these inflows.
```

Here AR and AP mean receivables and payables. The skill holds that the second half matters more than the first, because an owner who knows what is missing can judge the number, while one who doesn't will trust it completely.